Marc Lecoultre, Chief Technology Officer of the consulting firm OWT, commented on the choice of Claude Code for the telemedicine provider Medgate in Anthropic's case study. He said: "We evaluated multiple AI coding solutions, but Claude Code's ability to understand complex healthcare domain logic while maintaining code quality standards was exceptional." OWT was Medgate's partner in the pilot.